Alongside its Claude Managed Agents files, an energy-forecasting team's monorepo carries the Python setup for its data scientists and the cluster manifests for its web service. An engineer previews a sync of the entire repository and finds entries in the plan that have nothing to do with Claude.

The cause is name overlap. When `ant apply`, the `ant` CLI command that syncs resource files (2.18.0 or later), walks a directory, it recognizes resources partly by file and folder names that other tools also use. Conda's `environment.yml` starts with `environment`, Kubernetes manifests can sit in a `deployments/` folder, and Claude Code plugins use the same names too. All of them can be taken for Managed Agents resources and applied.

The engineer avoids this by naming the intended files:

```sh
ant apply --dry-run agents/forecaster.md environments/cloud.yaml
```